**Three areas of the Zoom Video SDK for React Native**

Core wrapper, helpers, and types and enums are the three areas into which the Zoom Video SDK for React Native is divided by one reference file written for Claude. A developer who wants to know where a piece of that SDK belongs can look under one of those three headings. The file making this division is `module-map.md`, the React Native module map of the `video-sdk` skill. That skill is part of the partner-built Zoom plugin, which helps with Zoom integrations and is published in the anthropics/knowledge-work-plugins GitHub repository.